**Two problems, one error message (Claude Tag federated access)**

A host that isn't allowed and a federated connection that is unusable in a guest or shared Slack channel are separate problems, yet Claude Tag can report both with the same text. An admin should therefore check two things: whether the host Claude called is allowed, and whether the channel has guests, uses Slack Connect, or spans Enterprise Grid workspaces. The shared message is HTTP 403 with a reason that starts `request blocked: no rule`.